Install `httpx` and `authlib` if you plan to follow the Python examples for a Claude login. Direct HTTP calls do the work, starting from a base address set as `AUTH = "https://auth.claude.com"` and a return address for the browser such as `REDIRECT_URI = "https://app.example.com/claude/callback"`. The reason for writing requests by hand is that no SDK covers `auth.claude.com`, the host used by Sign in with Claude, a Beta Service on Claude Platform.